**Q: WordPress contact form says "submitted." No email, no lead. Anything for this in Claude?**

There is a skill for that symptom: `wordpress-missing-leads-troubleshooter`, in the WordPress Lead Generation & CRO - Automations.app plugin in the Claude marketplace. It diagnoses a WordPress contact form that says it submitted while leads or notifications are missing.

The skill uses redacted evidence to separate three kinds of failure. One is acceptance, or whether the submission was accepted at all. Another is the notification email. The third is CRM routing, the handoff of the lead to a customer relationship management system. Telling these apart shows at which stage your submissions are being lost.